**Q: I'd like a new `ant` command to ask for confirmation, or maybe pop open a browser. What do I need so the reviewers accept the interactive part?**

Give scripts a way through. REVIEW.md in the anthropics/anthropic-cli repository tells reviewers to report as Important a new prompt, full-screen view or browser launch that has no route for a script. A route can take one of two forms: a flag that skips the interactive step, or an error that names the alternative. A confirmation question and a browser launch both fall under this rule, which is among the repository's own rules for reviewing hand-written code in the `ant` CLI.